StackBlitz originally powered Bolt, its vibe coding tool, with an agent it had built internally. The team was planning a major overhaul when the Claude Agent SDK appeared. "We were looking at making a ton of improvements to our agent, looking at a v2," said Founding Engineer Dominic Elm. "But then the Agent SDK came and it just made a lot of sense to go with something that is already used by so many people." The decision moved the company's small AI team from building and maintaining agent infrastructure to product innovation.